**Skills as the home for procedures in Claude Code**

Skills in Claude Code are folders of instructions, scripts and resources that Claude loads dynamically. In "Steering Claude Code," published June 18, 2026, Anthropic advised that procedural instructions belong in a skill rather than in CLAUDE.md, the markdown file that loads at session start and stays in context. Its examples of such procedures were deploy workflows, release checklists and review processes. Claude Code ships with skills of its own, and users can also write custom ones.